Five sources per research task became fourteen as newer Claude models gained agentic capability, by the account of the agent platform Dust in Anthropic's case study, which leaves the model versions unnamed. Stanislas Polu, Dust's co-founder and CTO, described the newer models exploring adjacent information on their own initiative and synthesizing across what they found, going beyond simply answering the question. "That behavior is exactly what enterprise agents need," he said of what Dust had observed.